The entity-compliance skill in the corporate-legal plugin (`anthropics/claude-for-legal`) assigns each filing a starting status when Claude first writes the compliance tracker. The rules depend largely on `last_filed`, the recorded date of the last filing:

- `current`: `last_filed` falls within the current filing period.
- `due_soon`: the filing is due within 90 days and has no `last_filed` for the current period.
- `overdue`: the due date has passed and there is no `last_filed` for the current period.
- `unknown`: `formation_date` is missing, or the state is not in the reference table.